**No website, no cookie, same obligation**

Rafael maintains a tool for a machine shop's inventory assistant, and it has no web front end. It needs to send staff to a supplier's site to authorize ordering. The examples he has seen check a browser login cookie, which his tool cannot do, so he considers skipping the check.

His tool is a Model Context Protocol (MCP) server using URL mode elicitation, which directs users to an external URL, and skipping is not allowed. The 2026-07-28 MCP specification recognises that a server may not be accessible via the web and may be unable to use a session cookie to identify the user. Such a server must use a different mechanism to confirm that whoever opens the elicitation URL is the same user for whom the elicitation was generated.

Rafael chooses the mechanism himself, and it MUST be resilient to an attacker modifying the elicitation URL.